When token limits draw near, older context can be summarized automatically on the Claude Platform, and the feature that does so is called compaction. Clearing out tool calls and results automatically is the job of a second feature, context editing. Both sit alongside a context window that holds as many as 1 million tokens.